# Briefing: Provider Letters from the Prior Authorization Review Skill

**Subject.** The Prior Authorization Review Skill is a Claude Code skill published in Anthropic's GitHub repository anthropics/healthcare. It is aimed at Medicare Advantage, Commercial and Medicaid MCO payer organizations, and it checks providers' prior authorization requests for medical necessity against coverage policies.

**Responsibility.** The skill's recommendations are drafts. They require review by appropriate professionals, and responsibility for final decisions stays fully with the payer.

**Where letters fit.** Letters come from Subskill 2, Decision & Notification, which has five steps. Claude first loads the assessment, and the reviewer then confirms or overrides the recommendation. Decision-specific content is generated third. Creating the decision waypoint file and displaying a final summary follow as steps four and five.

**Formatting.** A payer can supply its own templates in the `prior-auth-review-skill/assets/` folder. The subskill directs Claude to check that folder before generating letters and, if it finds a template for the decision type, to use it as the base. When no such template exists, Claude is to produce a nicely formatted PDF using the placeholders that `notification-letter-templates.md` defines.

**Mandatory disclaimer.** Every notification letter must carry a prominent notice at the top, ahead of all other content, headed "AI-ASSISTED DRAFT - REVIEW REQUIRED". The notice makes three statements:

- Coverage policies reflect only the Medicare policies known as LCDs and NCDs.
- Payer-specific policies were not applied if the review is for a commercial or Medicare Advantage plan.
- "All decisions require human clinical review before finalization."